**A chat that worked for several turns now returns a 400**

A chat application on the Claude API sends the beta for server-side fallback on some requests but not on others. One turn falls back to another model after a refusal, and its `fallback` block goes into the stored history. The next request is sent without any `server-side-fallback` beta, so the API doesn't accept that block. The result is a 400 `invalid_request_error` located at `messages.{i}.content.{j}`, whose text begins `Input tag 'fallback' found using 'type'` and ends with the list of expected tags.